**Q: We have house rules for report formatting. How can a Claude Managed Agents agent have them in memory from its very first session? Using Python.**

Seed the memory store with them. A memory store (beta) is a collection of text documents that persists across sessions, and you can load reference material into it before any agent runs. Each document gets a path and content. Here `store` is a memory store you have already created:

```python
client.beta.memory_stores.memories.create(
    store.id,
    path="/formatting_standards.md",
    content="All reports use GAAP formatting. Dates are ISO-8601...",
)
```

Seeding is optional. If your rules are long, split them into several focused files, since one memory is capped at 100 kB (about 25k tokens).